Will an upgrade of Claude's code execution tool break a job in which Claude only ever runs Python? The Python execution itself behaves exactly as it did, and the workflow needs no rework under `code_execution_20250825` or later. The exception lies in any code that reads response blocks programmatically, because the current versions return different block types. This backward compatibility covers Python-only workflows that were created for the legacy tool type `code_execution_20250522`.